A genealogy assistant built on the Claude API accompanies hobbyists through research sessions that stretch across hundreds of turns. Its developer wrote a function that drops the oldest messages when the history grows too large, and wants something that keeps the gist of them.

Compaction is the Claude Platform feature for long sessions like these. It works on the server: the model writes a summary, and that summary replaces the older turns, so the application needs no summarizing code of its own.

The change has a consequence for quality. From then on, the model reads the summary where the original turns used to be. Adopting compaction therefore calls for a recall check on an eval, the app's set of scored test tasks. Here, that means asking late in a test session for a birth year or parish name mentioned near its start.